Claude Opus 5.5, named `claude-opus-5-5` in Claude API calls, has a context window of 1 million tokens. The context window is the most tokens a model can take in one request, counting Claude's answer as well as the input. An app that sends requests to Claude Opus 5.5 should therefore keep its input token limit below 1 million tokens, with room left for the answer.